An aquarium-care app answers water-chemistry questions using Claude Fable 5.2 (`claude-fable-5-2`). The developer assumed the platform would quietly try another model whenever a question was declined, but declined questions just end, so a hand-written second request was bolted on.

Refusal fallbacks on the Claude API do this job, but they are opt-in. Without them, a refused `claude-fable-5-2` request simply stops. Adding the server-side `fallbacks` parameter, a beta feature, changes that: on a policy decline the API re-runs the same request on the fallback model inside the same call. Including it by default in `claude-fable-5-2` code is the recommended practice. In TypeScript, these lines go into `client.beta.messages.create`:

```typescript
betas: ["server-side-fallback-2026-07-01"],
fallbacks: [{ model: "claude-opus-4-8" }],
```

The fallback model can refuse too. The Batches API rejects the parameter, it is unavailable on Amazon Bedrock, Vertex AI and Microsoft Foundry, and it is not listed for Claude Platform on AWS.